Imagine a Java reporting job whose Claude API key is not limited to one workspace. The job states which workspace it means by sending that workspace's id, a value shaped like `wrkspc_...`, in a header. With the Anthropic Java SDK this is configured while building the client: credentials still come from the environment through `.fromEnv()`, and `.putHeader` attaches the id under the name `anthropic-workspace-id`.

```java
AnthropicClient client = AnthropicOkHttpClient.builder()
    .fromEnv()
    .putHeader("anthropic-workspace-id", "wrkspc_...")
    .build();
```